Collaborative multi-agent systems, in which AI agents coordinate as peers without central control, succeed through frameworks for collaboration, according to Anthropic's "Building Effective AI Agents" guide. Such frameworks define the division of labor, problem-solving approaches and effort budgets rather than giving strict instructions. The guide names two further challenges for these systems: preventing agents from bouncing tasks indefinitely and implementing robust conflict resolution mechanisms.